For work with flights, Claude can draw on seven tools with "flight" in their names once a certain travel plugin is connected. Five begin with that word: flight_status_for_segment, flight_route_lookup, flight_quickadd, flight_quickadd_lookup and flight_booking_link. The remaining two are get_flight_change_history and get_flight_airport_conditions. All seven are listed for Tineo, whose itinerary edits never book or alter a provider's reservation. A Tineo account is needed.